**Model, token limit, prompt: how are they put together into a request in Rust?**

With a builder chain. The Anthropic Rust SDK (in beta) represents a Claude Messages request as `MessageCreateParams`, and `MessageCreateParams::builder()` gives you one method per parameter:

```rust
use anthropic::types::messages::{MessageCreateParams, MessageParam, Model};

let params = MessageCreateParams::builder()
    .model(Model::ClaudeOpus5_6)
    .max_tokens(1024)
    .messages([MessageParam::user("Name three uses for a paperclip.")])
    .build();
```

`model` takes a `Model` value, `max_tokens` takes the limit, and `messages` takes an array of `MessageParam` values, where `MessageParam::user` creates a user turn. The compiler checks the chain: when a required parameter is missing, the code does not compile, so you catch the omission at build time. Send the finished value with `client.messages().create(params).await?`.